The Terraform module for Enterprise Frontier Safeguards (EFS) buckets on Google Cloud is supplied by your Anthropic account team. They send it once your organization is approved as an EFS platform, meaning a company that serves Claude with EFS (in beta) to its own end customers on Claude models on Google Cloud (Google managed). Unpack it into a `module` folder:

```bash
mkdir module && tar -xf download.tar -C module
```

Then check the files in the way that the module's `module/cms-setup/README.md` describes.